**Layout checks and content checks compared**

Two of the categories in the `competitive-analysis` skill's quality checklist look at a finished slide from different angles. The skill belongs to the Market Researcher agent plugin in Anthropic's financial-services GitHub repository, and Claude is instructed to run the checklist before finishing a competitive landscape deck.

| | Layout | Content |
|---|---|---|
| Number of items | Three | Four |
| Titles | Must fit without overflow | Must state insights, not topics |
| Slide elements | None may overlap | Charts must be real chart objects |
| Text | All of it within containers, with no clipping | Not listed |
| Numbers | Not listed | Each one has a citation |
| Time basis | Not listed | All metrics from the same fiscal period, or flagged |

Slide titles are tested in both categories, for different things. A title could express a clear insight and still fail layout by spilling out of its space. It could also fit neatly and fail content because it only names a topic. In a similar way, a chart may sit clear of every other element and still fail content if it is not a real chart object.

The fiscal period item is the one check in these two categories with a stated alternative: metrics from a different period pass if they are flagged.

The skill also tells Claude to run standard visual verification checks on every slide. Its stated reason is that overlaps, overflow and low-contrast text do not show up when reading back the XML, and visual checks catch them.